**Questions and answers about the stakeholder-update skill**

*When is this skill the right one to use?*
The stakeholder-update skill, part of Anthropic's Product Management plugin, is intended for weekly or monthly status reports to leadership, launch announcements, and escalations of a risk or blocker. It also suits cases where the same progress must be retold as an exec brief, an engineering-detail version or a customer-facing version.

*Which readers does it recognize?*
Five groups are defined. Leadership updates are brief, high-level, strategic and centered on outcomes. Engineering updates carry technical detail, implementation context, blockers and needed decisions. Updates for cross-functional partners concentrate on shared goals and dependencies. Customer or external updates stress benefits, give clear timelines and avoid internal jargon. Board updates are metrics-driven, strategic, risk-focused and very concise.

*Should an executive update show Green whenever possible?*
No. Executive updates open with a Green, Yellow or Red status, and the skill advises that the color reflect your own genuine assessment and not what you think leadership wants to hear. It describes Yellow as good risk management and not as a failure.

*Does every risk belong in the executive version?*
The skill advises including only those you want help with. A risk you are already handling is left out unless executives need to know about it.

*What happens once a draft exists?*
Claude is instructed to check whether tone, level of detail or emphasis should change. It also offers to format the text for its delivery channel: email, chat post, doc or slides. Where a chat tool is connected, it offers to draft the message for sending.